**Q: I'm new to research tooling and a colleague mentioned Kepler Finance. What does it actually do, and where does Claude come in?**

Kepler Finance is a research platform for financial services, made by the startup Kepler. Analysts ask it questions in plain English and, as Anthropic's April 30, 2026 profile of the company describes it, receive instantly verifiable answers. Two parts power the platform. Claude is the reasoning and interpretation layer, which works out what the question means and what the answer needs. Kepler's own deterministic infrastructure serves as the trust and verification layer, handling operations that must be provably correct, such as computing a ratio or resolving a fiscal period.